Did the new onboarding email get more use out of the print shops on a proofreading tool? Its developer wants last week's activity for one shop next to a longer stretch, and he wonders whether this morning's jobs are counted yet.

If the shops are customers under Claude Platform OAuth (beta), the Claude Console User profiles page has the numbers. Its list gives three figures per user profile over the last 28 days: **Requests**, **Tokens** and **Your spend**. Clicking the shop's profile opens its usage over the last 7, 28 or 90 days, so he can set 7 days against 90.

This morning's jobs may be missing. The figures refresh about once an hour, and a request can take a few hours to appear.